# Timeline: the three time windows in a test-failure triage

The fictional example reference `test-failures.md` in Anthropic's On-Call Kit (anthropics/oncall-kit) is laid out under five headings: Symptoms, First checks, Correlation table, Known causes and Escalation. Three time windows appear in it, two looking back and one looking forward.

**The last 6 hours, against the same window yesterday.** The first check, "Scope it", uses this comparison of failure rate by pipeline (`ci.test.failure_rate by pipeline`, queried from `{{metrics}}`). It settles whether one pipeline or all of them, and one test or many, are involved.

**The 2 hours before the rate moved.** The second check, "Timeline", locates the moment the failure rate changed and lists every change in the 2 hours before it. Four kinds are named:

- deploys of CI-infrastructure services
- config or flag changes
- merges to the pipeline definitions
- runner-image updates

The information comes from `{{deploys}}` and from `{{code}}`, specifically recent merges to ci/ paths.

**The remaining checks.** Third is the silent-skip check and fourth is reading one failure honestly. The four run in order, and triage stops once the timeline explains the symptom.

**About 30 minutes for a revert.** This is the expected resolution window for filter or config reverts. If the executed-test count has not recovered when it ends, the reference treats the hypothesis as wrong and sends the responder back to the first checks, this time with the skip-set ruled in rather than out.

Urgency depends on breadth. Broad failures that block merges are a page-severity incident per `ONCALL.md`, whereas a single-test flake gets a business-hours ping to the owning team instead of a page.